**Analyzing BigQuery data with Claude in Google Sheets**

To have Claude analyze rows that come live from BigQuery, extract them first by choosing Data, then Data connectors, then Extract, which places them in a regular tab. The extraction is required because tabs showing live BigQuery data, known as Connected Sheets tabs, are closed to the beta Claude for Google Workspace extension for both reading and editing.